**Buffering chat input in an async tools agent**

An agent's chat box can accept typing at any moment, but the conversation can't always take it. With async tools on the Claude Messages API, which let a slow custom tool report its result later, the application buffers the input in three situations: a server tool call has not finished, an MCP connector call has not finished, or code that Claude runs through programmatic tool calling has not finished. The buffer is released after a response that leaves none of these open. Until then, the only block type permitted in the `user` message is `tool_result`.